Three questions can be put to QuickBooks data from inside Claude: who owes the business money, which bills are coming due, and what is driving revenue. A/R and A/P aging answer the first two, and a breakdown of sales by customer or product addresses the third. The listing that describes these capabilities belongs to the "[Retiring] Intuit QuickBooks" connector, which leaves the directory on Dec 22, 2026.